# Lab exercise: telling apart the two tokens in an EKS pod

An EKS pod that uses Workload Identity Federation (WIF) to reach the Claude API can hold two Kubernetes-projected tokens. This exercise traces each one to the YAML that produces it.

**Token A** exists because of an annotation on the ServiceAccount:

```yaml
metadata:
  name: inference-worker
  namespace: inference
  annotations:
    eks.amazonaws.com/role-arn: arn:aws:iam::123456789012:role/inference-worker
```

On detecting `eks.amazonaws.com/role-arn`, the EKS pod identity webhook automatically projects an IAM roles for service accounts (IRSA) token. Its audience is `sts.amazonaws.com` and its path is exposed as `AWS_WEB_IDENTITY_TOKEN_FILE`. It serves AWS role assumption and AWS API calls.

**Token B** exists because you ask for it in the pod spec:

```yaml
serviceAccountName: inference-worker
volumes:
  - name: anthropic-token
    projected:
      sources:
        - serviceAccountToken:
            audience: https://api.anthropic.com
            expirationSeconds: 600
            path: token
```

The container mounts this volume at `/var/run/secrets/anthropic.com` with `readOnly: true` and sets `ANTHROPIC_IDENTITY_TOKEN_FILE` to `/var/run/secrets/anthropic.com/token`.

**Task.** Decide which token has these claims:

```json
{
  "iss": "https://oidc.eks.us-west-2.amazonaws.com/id/6FA42E7BFDE8549CB...",
  "sub": "system:serviceaccount:inference:inference-worker",
  "aud": ["https://api.anthropic.com"],
  "kubernetes.io": {
    "namespace": "inference",
    "serviceaccount": { "name": "inference-worker", "uid": "..." }
  },
  "exp": 1775524120,
  "iat": 1775523520,
  "jti": "..."
}
```

**Answer.** These claims belong to token B, the one the Anthropic exchange needs. The `serviceAccountToken` projection set `aud` to the Anthropic URL. It is a JSON Web Token signed by the cluster's OIDC issuer, which `iss` names. The `sub` value has the form `system:serviceaccount:<namespace>:<service-account-name>`, and the `kubernetes.io` claim gives the namespace plus the service account's name and uid. Token A is not for this exchange.